**I already send `managed-agents-2026-04-01` everywhere. That unlocks Dreams too, right?**

Not Dreams. When Dreams for Claude Managed Agents arrived as a research preview on May 6, 2026, the dream endpoints were gated by their own beta header, `dreaming-2026-04-21`, and you had to request access. Dreams is the feature that reorganizes an agent's memory store using past session transcripts. Your standard `managed-agents-2026-04-01` header did cover three other features from that period: memory, which entered beta on April 23, 2026, plus multiagent orchestration and Outcomes, which both entered beta on May 6, 2026.